Extracting fields from a steady stream of documents, or running many subagent tasks inside an agent system, puts pressure on both volume and response time. Labeling inputs and routing them to the right handler create the same pressure. The Claude Platform model built for this high-volume, latency-sensitive profile is Claude Haiku 5.5. It comes with adaptive thinking, so it chooses when to think and for how long, and developers can set `effort` to balance quality against cost and speed.